No more than 2 lines per bullet point and no more than 6-7 bullets per content box, with the bullet count adjusted to the available space, is the guidance for text on a pitch deck slide. A lone word on a new line, called an orphan word, is avoided by changing the line breaks, and examples in parentheses either stay on the bullet's line or sit indented under it. Anthropic's Pitch Agent plugin gives these limits in its pitch-deck skill's `formatting-standards.md`.